**Main Zoom MCP server versus Zoom Docs MCP server**

The Zoom plugin for Claude, a partner-built plugin in anthropics/knowledge-work-plugins, bundles more than one Zoom MCP server. Its `zoom-mcp` skill draws a line between the main server and the one dedicated to Zoom Docs.

| | Main Zoom MCP server | Docs server (`zoom-docs-mcp`) |
|---|---|---|
| Host | `mcp-us.zoom.us` | `mcp.zoom.us` |
| Purpose | Semantic meeting search, meeting-linked asset retrieval, recording resource retrieval | Zoom Docs creation and retrieval |
| Streamable HTTP (recommended) | `https://mcp-us.zoom.us/mcp/zoom/streamable` | `https://mcp.zoom.us/mcp/docs/streamable` |
| SSE (fallback) | `https://mcp-us.zoom.us/mcp/zoom/sse` | `https://mcp.zoom.us/mcp/docs/sse` |

Both servers recommend Streamable HTTP and keep SSE as the fallback transport, but their URLs differ in two places. The main server uses the host `mcp-us.zoom.us` with the path segment `/mcp/zoom/`, while the Docs server uses `mcp.zoom.us` with `/mcp/docs/`.

Their jobs differ as well. The main server is Zoom's hosted MCP server for AI-agent access to meetings, their assets and their recordings. The Docs server was purpose-built for Zoom Docs, and the skill directs any Docs-specific MCP work to it instead of the main server.

For permissions, the skill cites the official Zoom Docs MCP page, which shows two granular OAuth scopes for the documented Docs tools. `docs:write:import` allows creating a new file by import, and `docs:read:export` allows reading file content in Markdown format.